MagicSchool's normal retention and privacy policies apply to teaching content that arrives from Claude, just as they would to content an educator saved by hand in MagicSchool. The imported material is kept in the educator's MagicSchool Resource Library. These storage terms describe content brought in through the MagicSchool Connector, which the Claude marketplace lists as MagicSchool AI.